Two outcomes are possible for code that serves Claude's shell requests, and they are tested in a fixed order. A reset request comes first and is answered with a short confirmation after the session has been reset. Otherwise there is a command to execute in isolation, since its text is untrusted, and the reply holds stdout and stderr together. In Python, with `reset_session` and `run_isolated` as the developer's own helpers:

```python
if tool_input.get("restart"):
    result = reset_session()
else:
    result = run_isolated(tool_input["command"])
```

Here `tool_input` is the `tool_use.input` of the Claude API's bash tool, `bash_20250124`.